Wei is an HR data analyst at a logistics firm. Before recommending that colleagues ask Claude questions about staff data, he wants to know by name which tools Claude has for reading employee records and datasets.

The BambooHR listing in the Claude marketplace shows them. Its employee tools include `get-employee`, `get-employee-table-data` and `get-employees-directory`. Its dataset and field tools include `get-data-from-dataset-v2`, `get-fields-from-dataset-v1-2` and `get-field-options-v1-2`. These sit alongside the listing's description of what Claude can do with BambooHR connected, which covers looking up employee records, running saved reports and building ad hoc queries against employee data. Wei copies the six names into his recommendation exactly as listed, version suffixes included, and adds that every request operates under the access of the BambooHR account that connected.